**Q: I wrote the renewed certificate files to my Claude Enterprise MCP tunnel. How do I know they took effect, and how long should I watch?**

Read the `mcp-proxy` log, which is the log of the tunnel's proxy. Within 2 minutes of writing the files, it shows:

```
TLS certificate reloaded
```

Look for that line on each install of the MCP tunnel, because both files are written to every install and each one needs its own confirmation.

Helm has one special case. If the pods are in `Init`, delete them so that they restart, and skip the log check. In other cases, a line still missing after 2 minutes means you should look through the log for a failure message such as `reload cert failed`.